Vanguard Advisor Tools, a connector that brings Vanguard's model portfolio data into Claude, is meant for advisors. In the words of its Claude marketplace listing, it returns the data "so that advisors can research and compare solutions and move from analysis to implementation with conviction." That description of the benefit is the listing's own claim about how advisors would use the connector.